**Worked example: a lookalike search with the Common Room prospect skill**

Suppose a seller names a reference company and asks Claude to "find companies like" it. The prospect skill in the partner-built Common Room plugin lays out these steps.

**Finding the reference company.** Claude is told to look in Common Room first. In this example the company isn't there, so the next stop is Prospector, queried through `ProspectorCompany`, the object type for companies not yet in Common Room. The filter is `groupWebsite` `eq` the company's domain, an exact match. The skill warns that `like` returns unrelated companies. Web search comes in only if Prospector returns nothing.

**Proposing criteria.** From the reference company Claude extracts industry, employee range, tech stack, funding stage and geography, and offers them as filter criteria. The seller confirms which ones matter before the search runs. Here the seller keeps industry and tech stack.

**Running the net-new query.** Because the default fields are just `id` and `name`, the query itself asks for `primaryWebsite`, `employees`, `revenueRange`, `subIndustry`, `technologies`, `raised` and `location`, so that no second call is needed.

**Refining.** Say the search returns 120 companies. With 50 or more results, the skill calls for a summary and a suggested filter to narrow by, such as geography. The seller picks a region, and Claude applies it as a change to the current filter, not as a new search. If that leaves three companies, the other half of the rule applies: with fewer than 5 results, Claude names the criterion to relax.

**Adding news.** Once the list is usable, the top 3–5 companies get a quick web search for recent funding, product launches and leadership changes, which Prospector doesn't cover.